Delegation, one of the four competencies of the AI Fluency Framework, has three parts in the Claude Academy course "AI Fluency for creative work": Problem Awareness, Platform Awareness, and Task Delegation. By the end of the course, learners are able to apply all three to a real project.